**Counting what one job really uses**

A property-maintenance scheduler calls Claude Opus 5.6 several times per ticket, checking calendars and vendor lists between calls. Its developer logs token use from the last response only, and the totals look too low to plan around.

To size a task budget (the beta, advisory token total for an agentic loop on the Claude Messages API, header `task-budgets-2026-03-13`), measure the whole loop without `task_budget` set. Add up `usage.output_tokens`, which covers text, thinking and tool calls, over every request. Then add the tokens of the tool results appended between requests. In Python:

```python
# responses: every response in this ticket's loop
# tool_result_tokens: your count for the appended tool results
task_spend = sum(r.usage.output_tokens for r in responses) + tool_result_tokens
```

Repeat this across a representative sample of tickets to get the per-task distribution.